**The `features` map of `BetaUserProfileEfsProgram`**

`features` is a field of `BetaUserProfileEfsProgram` in Anthropic's beta User Profiles API, holding the Enterprise Frontier Safeguards features keyed by feature.

```
features: map[BetaUserProfileEfsFeature]
```

The keys are `data_retention_exemption` (use of models that normally require data retention, without the data being retained), `cmek` (customer-managed encryption keys) and `storage` (customer-owned storage). Every feature that the caller's organization may read has a key, approved or not, and a missing key does not mean that the feature is inactive. Anthropic may add features, so a caller should ignore any key it does not recognize.